# Pull request feedback: first Terraform configuration for Claude on Google Cloud

A teammate submitted this configuration for the Anthropic Terraform provider, aimed at Claude Models on Google Cloud (Anthropic managed). The intent was to create a workspace and start using it right away.

```hcl
provider "anthropic" {
  platform             = "google_cloud"
  google_cloud_project = "my-project-id"
}

resource "anthropic_workspace" "research" {
  name = "research"
}
```

**Approved: `platform`.** This argument chooses the cloud platform, and `"google_cloud"` is the right one of its three values (`"aws"` and `"bedrock"` are the others). The Terraform Registry page at `registry.terraform.io/providers/anthropics/anthropic` has every argument if you want to check the rest.

**Blocking: `workspace_id` is missing.** On Google Cloud the block needs all three of `platform`, `google_cloud_project` and `workspace_id`. Use the ID of the Default Workspace or of a workspace made in the Claude Console. A workspace from `anthropic_workspace` also qualifies, provided that a separate configuration creates it.

**Blocking: role for the workspace resource.** `anthropic_workspace` acts on the whole organization, so whoever applies it needs `roles/claude.admin`. The same would hold if you added `anthropic_external_key` later.

**Question answered: where is the credential?** Authentication here comes from Application Default Credentials. Confirm that the account behind them has an IAM role on `my-project-id`.

**Requested change:** keep workspace creation in a configuration of its own, and give every provider block, including that one, this shape:

```hcl
provider "anthropic" {
  platform             = "google_cloud"
  google_cloud_project = "my-project-id"
  workspace_id         = "wrkspc_01AbCdEf23GhIj"
}
```